# Worked Example: Tracing Speed Through Claude API Server-Side Fallback

A coding assistant sends a Claude API request in fast mode (`speed: "fast"`) with server-side fallback, in which the API itself tries another model after a refusal. The first model refuses. Call the fallback Model B, and follow its attempt through four situations.

**Case 1: no `speed` on B's entry, fast mode available with room.** The request asked for fast and the team has fast mode on B, so the attempt runs fast and is billed at fast speed.

**Case 2: no `speed` on B's entry, no fast mode on B.** The attempt proceeds at standard speed.

**Case 3: no `speed` on B's entry, B's fast mode rate limit reached.** Standard speed is used again. Rate accounting deserves attention here: an attempt that is refused at fast speed and runs at standard speed is counted twice against B's requests-per-minute limit. Ten such attempts use twenty requests.

**Case 4: B's entry sets `speed: "standard"`.** The entry overrides the request, and the attempt is standard even when fast capacity is free.

To learn which speed ran, the team reads `usage.speed` on the response. That check is weaker for streamed calls. The field retains the value from the stream's first event, so if B takes over later, it does not describe B's attempt, and no other field does. Pinning the entry to `"standard"`, as in Case 4, lets the team know B's speed from its configuration.